After 3 consecutive months without participating in a Model Context Protocol (MCP) group, a WG Member (the group-level tier for sustained contributors with demonstrated expertise) is moved to a status called emeritus. The move can be reversed, since showing renewed participation allows the person to come back. People who hold the tier also have an upkeep duty: the group's member list carries their name, organization and Discord handle, and keeping those entries up to date is up to each WG Member.